The `/brief` skill comes already built inside the Legal plugin for Claude Cowork, and its design follows how a working legal team uses it. The skill knows two things about the team's records: where past decisions are stored and how reviews are structured. When it runs, it writes back what was concluded and attaches a citation to every claim, so each statement can be traced to its origin.